**Repo for the computer use Docker demo?**

*Someone showed me a container setup from Anthropic and I lost the link.*

It's in the `anthropics/claude-quickstarts` repository on GitHub, in the `computer-use-demo` directory:

```
https://github.com/anthropics/claude-quickstarts/tree/main/computer-use-demo
```

That directory holds the complete Docker-based reference implementation of Claude's computer use tool, the feature that gives Claude screenshot, mouse, and keyboard control of a desktop environment. Because computer use is a client-side tool, your application has to run each action in an environment you control, and this implementation is a place to get started. When you try it, review and verify Claude's actions and logs.